**`initialize` and `notifications/initialized` in SEP-2575**

`initialize` and `notifications/initialized` formed the initialization handshake of the Model Context Protocol (MCP), which established session state between client and server. SEP-2575, "Make MCP Stateless", created 2025-06-18, removes both. Their jobs are divided: version negotiation happens on each request through `MCP-Protocol-Version` headers and `_meta` fields, while capability discovery is handled by the `server/discover` RPC. The proposal has Final status and is preserved as a historical record of the accepted design, so the current MCP specification and its changelog give the authoritative requirements.